**Generating and saving PKCE values on iOS for Zoom OAuth**

An iOS app using PKCE (Proof Key for Code Exchange) with Zoom needs randomness for its secret verifier, a hash for the challenge, and a secure place to keep the verifier. The Swift code in the Zoom plugin's guide, from Anthropic's knowledge-work-plugins repository, meets the first need with 32 bytes from `SecRandomCopyBytes` and the second by passing the verifier's UTF-8 data to CryptoKit's `SHA256.hash(data:)`. For storage it writes to the Keychain through `KeychainWrapper`.

```swift
_ = SecRandomCopyBytes(kSecRandomDefault, buffer.count, &buffer) // 32-byte buffer
let hash = SHA256.hash(data: verifier.data(using: .utf8)!)
KeychainWrapper.standard.set(verifier, forKey: "pkce_verifier")
```